Claude Tag supports Workload Authorization Grant (WAG), an open standard built on OAuth that gives agents a traceable identity and scoped access to tools and systems. Admins in Claude Tag use federated agent access to choose which Slack channels can reach a system. As of December 8, 2026, Anthropic offered WAG in Claude Tag as a public beta.